**Q: To try Claude Science, our HIPAA organization needs the unified HIPAA configuration. Can we apply it as a test and roll back later?**

No, applying the unified HIPAA configuration can't be undone. It is required for setting up Claude Science (beta, not HIPAA eligible) in a HIPAA organization, and it has costs. Your organization loses Claude Tag, Claude Code Review, Claude Security and some other features. If you have zero data retention for Claude Code, that ends too.

The order matters: members back up their Cowork and Claude Code work first, and then the Primary Owner applies the configuration. An organization with zero data retention must contact its Anthropic account team beforehand to request the configuration.